A developer building an invoice-reconciliation tool moved her agent onto her own servers, and now the agent reports an empty folder where the customer's spreadsheets should be. She keeps looking for a setting that makes Anthropic attach them.

In Claude Managed Agents (beta, header `managed-agents-2026-04-01`), a self-hosted sandbox is an execution space that runs on your own infrastructure, and Anthropic doesn't mount files or GitHub repositories into it. Anything specific to a session has to be staged by your own code.

Her fix belongs in the code that launches each sandbox, such as a spawn script called by `ant beta:worker poll --on-work`. She records where the spreadsheets live in the session's `metadata` field. The script retrieves the session with `GET /v1/sessions/{session_id}`, reads that reference, and copies the spreadsheets into the working directory before any tool runs.